To stop a Claude Managed Agent from rewriting reference documents, the fix is to attach the memory store in `read_only` mode. Where a founder raises compliance or data residency, the fix is different: a sandbox environment self-hosted on the founder's infrastructure. These two pairings come from the boundaries question in the founder interview of Anthropic's launch-your-agent skill, which treats them as post-session hardening rather than part of the first version.